Dmitri writes a mod (an extension that adds hooks and interface elements to Claude Code) for his game studio. He wanted a reminder of the current ticket to appear where people type, but inserting it as ordinary text meant it got sent along with every message. He also wanted a way to open a helper agent's conversation on request.

Two additions in Claude Code 2.1.300, dated October 14, 2026, fit. The first is `virtualText` in a mod's prompt decorations: text drawn in the prompt box that never enters the draft or the submitted prompt. The second is `$.ui.view`, which shows an agent's transcript in the main view when you ask:

```js
$.ui.view({ agentId }) // show that agent's transcript
$.ui.view({})          // go back
```

Passing an empty object returns from the agent's transcript.